**Questions about Create Agent fields in Claude Managed Agents**

The answers concern `POST /v1/agents`, a beta endpoint called with `anthropic-beta: managed-agents-2026-04-01`.

*Which identity does an agent run under if I specify nothing?*
The Anthropic-managed service account. It is the default execution principal for the agent's runs. Omitting `execution_identity`, sending null and sending `{"type": "service_account"}` all store that default.

*Do I need to supply an ID for the service account?*
No. It carries no identifier, unlike the `aws_role` identity, which needs a `role_arn`.

*Where can I record my own labels, such as an owning team or an environment?*
In the optional `metadata` parameter, which accepts arbitrary key-value pairs with string values.

```json
{"metadata": {"owner": "support-tools", "stage": "test"}}
```

*How much fits in `metadata`?*
Sixteen pairs at most. A key can be 64 characters long and a value 512, so a seventeenth pair or a 600-character value is over the limit.

*What does an MCP server entry contain?*
An item in `mcp_servers` has `type: "url"`, a `name` and a `url`. The `url` is the endpoint of the MCP (Model Context Protocol) server and may have up to 2048 characters.

```json
{"type": "url", "name": "orders", "url": "https://orders.example.com/mcp"}
```

*Why does the server need a name when it already has a URL?*
The `name`, 1–255 characters and unique in the array, is what `mcp_toolset` configurations use to refer to the server. Each server must have such a reference in `tools`, or it is rejected.